**Unattended Claude Code sessions in a dev container**

A development container (dev container) is a Docker container that a supporting editor connects to, so that the terminal and build tools run inside it instead of on the host. When Claude Code is installed there, it runs as a non-root user and its commands are confined to the container. Those two properties are why you can pass `--dangerously-skip-permissions` for unattended operation:

```bash
claude --dangerously-skip-permissions
```

The non-root condition is enforced. Launched as root, the Claude Code CLI rejects the flag, so `remoteUser` in `devcontainer.json` has to name a non-root account.

Confinement has limits. The project repository is bind-mounted into the container as the workspace, and Claude can modify any file in it, with the changes appearing directly on the host. Claude can also reach whatever the container's network policy allows. With prompts skipped, nobody gets the chance to review a tool call before it runs, which is the reason to pair the flag with network egress restrictions, meaning limits on the container's outbound traffic.

One example of such limits is in the `.devcontainer` directory of the `anthropics/claude-code` GitHub repository. That reference dev container brings together the CLI, an egress firewall, persistent volumes and a Zsh-based shell. Its `init-firewall.sh` script limits outbound traffic to the destinations the script allows. The reference is a working example to learn from before you build your own configuration, and it is not a maintained base image.

Under this flag, a dev container does not stop a malicious project from exfiltrating anything accessible inside it, including the Claude Code credentials in `~/.claude`. Work only with trusted repositories, monitor Claude's activities, and keep host secrets such as `~/.ssh` unmounted.